**The org-level spend limit**

The org-level spend limit in Claude Enterprise is a hard ceiling that covers all users and all surfaces. It should be used carefully, because reaching it affects everyone simultaneously, which can be disruptive. Most admins find that managing consumption through group and user limits gives better outcomes with less operational risk.